A warehouse team plans to have an agent reconcile stock counts overnight at 2 AM New York time. Skipping a night leaves the morning pickers with stale numbers, and running twice could post the same adjustments two times.

With scheduled deployments in Claude Managed Agents (beta), which start agent sessions on a cron schedule, the small hours need care. Schedules match the local wall clock literally. A time that does not exist on a spring-forward day, such as 2 AM, is not triggered at all. A time that occurs twice on a fall-back day fires twice.

When missed or duplicate executions are unacceptable, there are two fixes: schedule outside the 1–3 AM local window, or use UTC. The team can move the job to 4 AM by setting the deployment's `schedule` like this:

```json
{
  "type": "cron",
  "expression": "0 4 * * *",
  "timezone": "America/New_York"
}
```